**Data exports and Claude's legacy memory**

Standard conversation history exports include both the memory synthesis and chat summaries for Team and Enterprise organizations on Claude's legacy memory, an experience a small number of organizations still use. The synthesis is Claude's summary of key insights across chat history. Every exported chat summary remains tied to the conversation it came from. All memory is retained, and exportable by admins, in accordance with the organization's data retention policies.